The Coralogix plugin for Claude includes four tools for reading documentation and guidelines. They are `read_dataprime_intro_docs_v1`, `read_metrics_guidelines_v1`, `read_rum_log_intro_docs_v1` and `read_rum_sdk_docs_v1`. Each name begins with `read_` and ends with `_v1`. These four are among the 16 tools shown on the plugin's listing in the Claude marketplace.